Who needs to say yes? A developer at a theater-ticketing company can't link a workspace to the company's Amazon S3 bucket and doesn't know whether to write to Anthropic or to a colleague.

The Admin API's `error.details.error_code` points the way. Customer-owned storage belongs to Enterprise Frontier Safeguards (EFS, in beta), and EFS needs Anthropic Human Review turned off. The code `approval_required`, returned by an attach or a Create Workspace request, means your organization doesn't have Anthropic's approval to turn that review off. The code `workspace_policy_violation`, listed for attach requests, means the refusal comes from your organization's own policy, for example one that requires Anthropic Human Review. A failed attach with either code changes nothing unless `message` lists saved changes, and `approval_required` on Create Workspace means no workspace was created.